**Q: A coworker told me there's a Claude plugin for text messaging called Sent. Is it SMS only, or does it handle other channels too?**

It covers more than SMS. Sent is a plugin listed in the Claude marketplace at claude.com/marketplace/plugins/sent, and its listing names three message types: SMS, WhatsApp, and RCS. The listing describes the plugin as a way to "Send and manage SMS, WhatsApp, and RCS messages with Sent," so the stated scope includes managing messages as well as sending them. The name refers both to the plugin and to the messaging provider that it works with. If you need WhatsApp or RCS alongside ordinary SMS, all three fall within what the Sent listing describes.